`mcp-proxy`, the proxy service in a Docker Compose deployment of MCP tunnels on Claude Platform (research preview), picks up a renewed server certificate by itself. It polls the path set in `tls.cert_file` and reloads the file automatically:

```yaml
tls:
  cert_file: /data/tls.crt
  key_file: /data/tls.key
```

This holds for both renewal methods: the setup component's `renew-cert` command with programmatic access, and signing by hand with `openssl` in the manual flow. Neither one calls for a restart afterward.